`slack.workspace_id` is a read-only String in the `anthropic_beta_claude_tag_slack_workspace` data source of the Anthropic Terraform provider, which is in public beta. The data source describes a Slack workspace the organization has connected, and its `slack` block carries Slack's own identifier for that workspace. The value begins with the letter `T`, as in `T0123ABCD`. The block has no other attribute.

```hcl
output "slack_workspace_id" {
  value = data.anthropic_beta_claude_tag_slack_workspace.example.slack.workspace_id
}
```